**Q: EACCES starting a background session in Claude Code. Fix?**

Start by waiting a few seconds, then open the session or dispatch it again. `EACCES` here means Claude Code couldn't run its own binary to start the background service, and on an npm installation that is usually because `npm install -g @anthropic-ai/claude-code` was replacing the file. If the message says Claude Code is being updated, hold off until the update finishes before retrying.

When the error persists and no npm install is running, your user account isn't able to run the installed binary. Check the permissions on both the binary and the directory that contains it, or reinstall Claude Code.